**Avoiding a second prompt-cache charge on a refusal retry**

An application that writes its own fallback logic sends a request to one Claude model, receives `stop_reason: "refusal"` from the Messages API because Claude declined, and resends the request to a different Claude model. In that sequence, the application risks paying the prompt-cache cost two times. For self-built retries of this kind, Claude Platform offers a mechanism that can prevent the duplicate cost, called fallback credit.